**What exactly should a tool passed to Claude Code's `--permission-prompt-tool` return? My old code sends `"updatedInput": {}` on every allow.**

Return one text block. Its text is one of these two JSON objects:

```json
{"behavior": "allow"}
```

```json
{"behavior": "deny", "message": "<reason>"}
```

To change the input of the tool call being approved, add `updatedInput` to the `allow` object.

The empty object in your code matches an older requirement. From v2.1.86 through v2.1.206, an `allow` needed `"updatedInput": {}` to keep the input. That requirement was limited to those versions. If Claude Code can't read the answer, it reports `Permission prompt tool returned an invalid result`, and the tool call waiting on the answer doesn't run.